On-demand compaction responses take one of two shapes, and HTTP 200 accompanies both. This applies to the Claude API beta `compact-2026-09-04`, which summarizes earlier messages on request.

| Outcome | `content` | `stop_reason` |
|---|---|---|
| Summary written | one signed `compaction` block, nothing else | `"compaction"` |
| No summary written | empty | the summarization call's own value |

Because the status code is identical, the response body is what separates the two outcomes.